# Review Checklist for Below-Tier ELA Materials

Anthropic's `k12-lesson-differentiation` skill, found in the k12-teacher-skills repository, splits a lesson into three tiers named Below, At and Above, after students' proficiency level. The checks here come from the skill's English language arts (ELA) reference and concentrate on the Below tier.

- **Is the standard's most demanding element still there?** Identifying an author's argument and writing a claim with evidence are the reference's examples. It maintains that such an element is what below-level students most need to encounter with supports, so removing it is the wrong move.

- **Is the work as engaging as that of the other tiers?** Rule R2 prohibits reserving richer texts or prompts for At and Above while Below receives drill-like work.

- **Do all tiers share one text and one essential question?** R2's formula is "different supports, not different tasks."

- **Are the supports of the expected kind?** Below students should move from supported access to scaffolded production, using chunked reading, pre-taught vocabulary, annotation guides and sentence supports with the grade-level text.

- **In a writing lesson, is the purpose intact?** The prompt and purpose must match across tiers, with frames, organizers and models as the variables. An argument turned into a summary for below-level students fails this check.

- **Do the other tiers line up?** At students read the grade-level text and do the task as it was designed. Above students read that text too and move beyond retrieval into author's craft, evaluation, cross-text connection or generative production.